The `/law-student:bar-prep-questions` skill in Anthropic's claude-for-legal law-student plugin has Claude grade a student's practice bar essay on four criteria once it is written. Issue spotting covers what the student spotted and what they missed. Rule statements are checked for accuracy and completeness. Analysis asks whether the rule was applied to the facts or whether both were just restated. Organization looks for an answer structure such as IRAC/CRAC or an equivalent, and for readability.